When `response.usage.cache_read_input_tokens` stays at zero across repeated Claude API requests that should share a prefix, something is changing unnoticed. Prompt caching is a prefix match, so any byte difference invalidates what follows it. Three design questions help a TypeScript developer find the cause: whether the system prompt is frozen, whether the tool order is deterministic, and where the volatile content (the parts that change per request) has been placed. A change that breaks the cache quietly in this way is called a silent invalidator.